**Duplicating Drive files and reserving IDs ahead of time**

File IDs can be allocated in the Google Drive API v3 before the create calls that will use them. The parameters `count`, `space` and `type` go to the endpoint that does this:

```
GET /files/generateIds
```

Duplicating an existing file, Workspace files included, is another job. The caller sends a File resource describing the duplicate, normally with `name` and `parents[]`. The google-drive-api skill in the claude-tag-plugins google-drive plugin lists that call as `POST /files/{fileId}/copy`.